**I put `"enableWorkflows": true` in my Claude Code settings, so that should force dynamic workflows on, right? They're still off.**

That key can't force anything. `enableWorkflows` only overrides your plan's default for you; it loses to any source that turns workflows off. Both the `disableWorkflows` setting and your organization's workflows policy take precedence over it, and so does the `CLAUDE_CODE_DISABLE_WORKFLOWS` environment variable for the session in which it's set.

Check whether a user, project, local, or managed settings file has `"disableWorkflows": true`, whether that environment variable is set, and whether your organization has a policy disabling workflows. Your `true` takes effect only once none of these is turning workflows off.